**Two timelines for one integration**

"How to integrate APIs seamlessly," an Anthropic article filed under Claude Code and dated October 27, 2025, made the case for replacing reactive debugging with systematic planning. The difference shows in the order of events.

**Reactive order**

1. The team codes the implementation and ships it to production.
2. Rate limits hit during peak traffic, so the team adds backoff logic, which makes a client wait before retrying.
3. Tokens expire mid-request, so the team adds refresh handling.
4. The next vendor behaves differently. The article observes that one vendor counts requests per user, another per IP address and another per API key, and that teams build this knowledge through months of debugging specific failure patterns.

**Planned order**

1. The team identifies failure modes with Claude during planning and validates its authentication strategy.
2. Vague tasks turn into specific ones. The article's example replaces "implement error handling" with adding exponential backoff and jitter for 429 responses, the HTTP status for too many requests. The aim is to prevent a thundering herd, in which many clients retry at once. Jitter is the random variation that spreads those retries out.
3. Error handling is built in from the start.
4. The integration ships with authentication, rate limits and edge cases already addressed.

The article accepts that traditional approaches work. Its objection is that they need extensive trial-and-error cycles to uncover failure modes that could have been anticipated upfront.